A machine learning engineer at a small logistics firm has to clean up some training data and then tune a model on it. She would like to run the whole job by talking to Claude.

Adaption, a plugin listed in the Claude marketplace, is built for this work. It connects Claude to her Adaption account so that she can prepare training data and fine-tune models from a conversation. On the data side, the plugin can import, adapt, augment, translate and generate data. On the training side, it can launch training runs and monitor them.

To set it up, she opens the listing at claude.com/marketplace/plugins/adaption and selects "Add to Claude". She then signs in with her Adaption account through OAuth and chooses which organization Claude can access. A first request could be "List my Adaption datasets".